In the `k12-lesson-plan-creation` skill from the anthropics/k12-teacher-skills repository, a lesson has one Design canvas, and each printed sheet on it is an artboard. Tiers, translations or an extra printable go on their own page of that same canvas as another series of artboards. A graphic that the teacher projects is handled differently: it goes on its own Design canvas page named "Teacher figures".